**Unsupported fallback models that are skipped**

Server-side fallback in the Claude Messages API can pass over models that lack async tool support. This happens on requests that carry the wait tool, a running result, or a late result from an async call. The consequence is that a refusal may be final: if no fallback model remains for that refusal's category, the refusal isn't replaced. The setting with this skipping behavior is `fallbacks: "default"`.